An AI agent that wants the content of a recorded Zoom meeting ends with one of two options: fetching the transcript file, or working from returned summary context. It gets there by invoking a search tool, after which MCP searches meetings or recordings by context and then retrieves the details of recordings that are transcript-capable. The Recording & Transcription guide in the partner-built Zoom plugin for Claude sets out these four steps under the name MCP Agent Flow.